Two kinds of access change can follow from connecting an AWS account or Google Cloud project to Anthropic for end customer user profiles. One is a loss: something Anthropic already gave the account or project, such as a data retention exemption, may end. The other is specific to Claude Models on Google Cloud (Google managed), where zero data retention (ZDR) may extend to every end customer in the project once the platform's company accepts ZDR terms. Both are possible effects of cloud account linking, which a platform has no way to reverse on its own.